A tester has described a checkout crash in a long Slack thread, and Mateo, a mobile developer, wonders where he should ask Claude for help and where the answer will appear.

With Claude Tag, the request is simply a Slack message. Mateo pastes his bug-fix prompt into the channel or thread where the bug lives. Claude works on it in an isolated workspace, posts progress in that thread, and delivers the result there too.

What comes back depends on the prompt. It can be a draft pull request (a proposed code change opened for review), a root-cause writeup, or a standing watch that triages new reports as they arrive. Mateo wants the cause first, so he posts:

```text
@Claude why is this failing? Trace it to a cause and post what you find — diagnosis only, no fix.
```

The channel needs a code connection such as GitHub for this work.